A network engineer linking a VPC to Claude Platform on AWS over AWS PrivateLink starts by finding the workspace's AWS region, since the interface VPC endpoint has to be created there. The region also goes into the service name chosen for that endpoint. With a workspace in `us-west-2`, the engineer uses `com.amazonaws.us-west-2.aws-external-anthropic`, following the pattern `com.amazonaws.{region}.aws-external-anthropic`.